**Defense in depth (Claude Code and Agent SDK)**

Defense in depth is the practice of layering several security controls so that a deployment gains additional protection. For Claude Code or Agent SDK agents in high-security environments, the layers to choose from include container isolation, network restrictions, filesystem controls, and request validation at a proxy. No single combination fits every deployment, because the right mix depends on the threat model and on operational requirements.